Payroll is coming up at a small printing firm, and the owner, Luis, wants to see how much money he has, how sales compare with last month and who still owes him.

The Cash & Finance section of the Business Pulse report puts those answers together. It is defined in the output template of the business-pulse skill in Anthropic's Small Business plugin, and it reports three headline figures:

- **Cash balance**, with its week-over-week (WoW) change.
- **MTD revenue**, meaning month-to-date revenue, against last month's figure, with the percentage change.
- **Outstanding AR**, meaning accounts receivable, the money customers owe, across the number of open invoices.

The section also includes a list headed "Overdue > 30 days." Each entry gives the customer, the amount and the number of days overdue, which tells Luis whose late payments are holding back his cash.